When a bundle in Claude Tag has no effect in a Slack workspace or channel, check whether the New version answers there, because bundles apply nowhere else. Admins control each workspace and each channel from its own page, which holds an enable switch and a version setting. Team plan organizations with the single **Respond in channels** switch lack the latter. The version setting is named **Claude Tag version**.